**A colleague quoted $8 in / $40 out for Claude Opus 5.6 fast mode on Google Cloud. Safe to put that in our estimate?**

First confirm which Google Cloud offering you use, because there are two. On Claude Models on Google Cloud (Anthropic managed), Anthropic's listed fast mode prices apply to Claude Opus 5.6: $8 per million input tokens and $40 per million output tokens. On Claude Models on Google Cloud (Google managed), Google Cloud sets fast mode prices, including the one for Claude Opus 5.6, so take the figure from Google Cloud's price list.

Fast mode is the premium option that provides up to 2.5x higher output tokens per second. Where Anthropic's prices apply, prompt caching multipliers and the data residency multiplier are applied on top of them.